**Q: Someone told me Anthropic ran a survey showing that most people would trust an AI over their best friend to buy things for them. Did Anthropic really find that?**

The research is Accenture's, not Anthropic's. Accenture cited it in a testimonial for Anthropic's commerce agent blueprint, published in the article "Building commerce agents with Claude." According to Accenture, its latest research found that 85% of consumers are now open to collaborating with an AI agent. It also found that nearly three in four would trust a personal AI agent more than their best friend to make a purchase on their behalf. Accenture argued from these figures that agentic commerce is more than a shift in how people shop and that it shapes what gets purchased, when, where and by whom.